**Kinds of contribution to the Zoom plugin**

The contribution guide of the partner-built Zoom plugin, a Claude plugin in anthropics/knowledge-work-plugins, sorts contributions into three kinds. Reporting issues covers documentation errors or outdated information, missing use cases or scenarios, and incorrect code examples. Improving documentation covers fixing typos, clarifying explanations, adding missing code examples and updating for new SDK versions. Adding new skills covers new use cases, new platform coverage and new integration patterns.